**A widget that shows on the laptop but not on the remote machine**

Kenji, a backend developer, uses a database tool that draws an interactive schema diagram in his Code session in Claude Desktop on 3P. When he works on a remote machine over SSH, the diagram never appears.

The diagram is an MCP App, an interactive widget returned by an MCP server that Claude Code connects itself. Claude Desktop 19.9903.0 or later shows these widgets in Code sessions on the device or in WSL, in a frame that the app serves itself rather than on `*.claudemcpcontent.com`. Code sessions on an SSH host don't show them, so Kenji needs a session on his device or in WSL.

Two other cases hide the widget. With `disableNonessentialServices` set to `true`, the conversation shows the plain tool result. A HIPAA-ready organization managed from the Enterprise Admin Console doesn't get these widgets.